**Why relayed approval text loses extra whitespace and odd characters**

When a tool approval prompt reaches a Claude Code channel server, any stretch of whitespace has been collapsed into one space. Invisible characters, characters that override text direction, and lookalikes of quotes and angle brackets have been neutralized as well. This cleanup happens in Claude Code v2.1.211 or later, ahead of the relay to the MCP server acting as the channel (a research preview feature). It applies to two fields of `notifications/claude/channel/permission_request`: the call summary `description` and the arguments in `input_preview`.